Oskar submitted a proposal to change part of the Model Context Protocol (MCP). A week later, the person who runs the working group for that area closed it. Oskar thought only the Core Maintainers could end a proposal, and he wants to know whether the closure stands.

A WG Lead, meaning a lead of an MCP working group, is allowed to triage Specification Enhancement Proposals (SEPs) and to close them, provided they fall within that working group's scope. The lead therefore acted within the role if Oskar's SEP belongs to the group's area. The closure is not beyond challenge, however. It is subject to appeal to the Core Maintainers, so Oskar can take his disagreement to them.